The `inbox` resource carries four Zoom Contact Center OAuth scopes in the granular scopes reference of the Zoom plugin for Claude. `contact_center:write:inbox:admin` creates an inbox, and `contact_center:read:inbox:admin` gets an inbox or its email notification list. `contact_center:update:inbox:admin` updates an inbox or an inbox email notification, while `contact_center:delete:inbox:admin` deletes inboxes. Listing inboxes falls outside that resource and has its own scope, `contact_center:read:list_inboxes:admin`.